Context management on the Claude API relies primarily on server-side compaction when conversations run long or workflows are agentic. It is needed because a conversation that keeps growing will eventually approach the limit of the context window, the text the model can reference while responding. Chat interfaces such as claude.ai have another option and can also manage the window on a rolling "first in, first out" basis.